To support Amazon Bedrock, the author of a veterinary appointment bot writes a helper that sticks `global.anthropic.` in front of every Claude model name. It matches three of the four latest models and gets one wrong.

The Bedrock IDs are better stored as literal values:

```
global.anthropic.claude-fable-5-2
global.anthropic.claude-opus-5-6
global.anthropic.claude-sonnet-5-6
anthropic.claude-haiku-5-5
```

Claude Haiku 5.5 has no `global.` prefix. A listed ID is the one used on Bedrock's bedrock-mantle endpoint, unless Bedrock serves the model only on its bedrock-runtime endpoint, in which case the ID is the model's inference profile ID.

Two more Bedrock details affect the setup. For Claude Sonnet 4.5 and later, Bedrock offers global endpoints, which route dynamically, and regional endpoints, which guarantee data routing. Bedrock also sets its own lifecycle dates for models.